**Saily in the Claude Marketplace**

Saily is an eSIM store. It sells mobile data plans meant for travel, and its plans cover 190+ countries. In the Claude marketplace on claude.com it appears as a plugin, under the one-line summary "Browse and buy eSIM data plans for 190+ countries" and with an "Add to Claude" link.

AI agents work with the store through the Saily MCP server, where MCP stands for Model Context Protocol. According to the marketplace listing, the server lets an agent do three kinds of work. The agent can browse plans by country, it can compare prices and data allowances, and it can help a user purchase an eSIM. Country, price and data allowance are therefore the attributes that an agent works with when a user is choosing among travel plans.

These abilities are delivered through tools, which are the named operations that an MCP server offers to an agent. The Saily listing names six of them:

- `browse_plans`
- `complete_order`
- `create_checkout`
- `get_payment_providers`
- `get_payment_status`
- `purchase`

One name in that list, `browse_plans`, refers to looking at plans. The other five names refer to the buying side: orders, checkout, payment providers, payment status and the purchase itself.